**Thinking blocks in my Claude API history are long. Could a summary stand in for the original text when I send them back?**

No. A replayed `thinking` block has to match what the Claude API returned, byte for byte. Summarizing it, truncating it, re-wrapping its lines or reformatting it in storage all produce `thinking_modified`. This is a 400 error of its own, and its message contains "cannot be modified". Running `prefix_diff.py`, the script that compares two requests in a preserved-thinking migration, gives this line:

```
! the thinking text of the block in messages[i] differs
```

Check any storage layer that trims or reformats thinking text, then change it to save each block exactly as received and replay that saved copy.